**Q: If I answer Yes when Claude Code asks to look at my session transcript, what precisely gets sent? Is my source code stripped out first?**

Your source code is not stripped out. Answering Yes to "Can Anthropic look at your session transcript to help us improve Claude Code?", the optional question that can follow the session rating, uploads three things to Anthropic: the conversation transcript, any subagent transcripts, and the raw session log file from disk. Known API key and token patterns are redacted before upload, but source code, file contents, and other conversation content go as-is. Anthropic retains shared transcripts for up to 6 months.

On Amazon Bedrock, Google Cloud's Agent Platform, Microsoft Foundry, and signed-in Claude apps gateway sessions, Yes saves the same payload locally under `~/.claude/feedback-bundles/` and does not upload it.